**Q: I come back from vacation to hundreds of Teams messages. Could Claude catch me up, post a reply for me, and maybe fix the permissions on one of our channels while it's at it?**

Claude can do the first, can conditionally do the second, and can't do the third. With a work or school account connected through the Microsoft 365 connector, Claude reads Teams channel and chat discussions, which covers catching you up.

Sending chat and channel messages is possible only when write actions are on for your organization. Changing Teams settings or permissions is outside what Claude can do, whether or not write actions are on. Teams also requires a work or school account, since a personal Microsoft account doesn't include it.